Free accounts on a wedding photography planner get ten weather checks per session. Once the tenth is used, the app, which runs on Claude Mythos 5.1, should take the `get_weather` tool away. Deleting it from `tools` works but wipes the whole prompt cache.

With mid-conversation tool changes (beta), the app leaves `tools` alone and appends a system message containing a `tool_removal` block to `messages[]`. In Python:

```python
{"role": "system", "content": [
    {"type": "tool_removal", "tool": {"type": "tool_reference", "name": "get_weather"}},
]}
```

The `tool_reference` identifies the tool by name. Position matters: the removal message must sit immediately before an assistant message, or be last in `messages`. Placing it just ahead of a user message breaks that rule, so the app appends the user's new turn first and the removal after it.

The request needs the beta header `inline-tools-2026-09-15` or `mid-conversation-tool-changes-2026-07-01`, and only the second exists on Bedrock Mantle and Vertex.